"And how much for two kids?" a parent types into a swim school's chat, right after asking about Saturday lessons. The Python backend forwards only that newest line to Claude, so the request says nothing about Saturdays or lessons.

Anthropic's car insurance support chatbot, which uses the Anthropic Python SDK with `claude-opus-5-6`, handles each turn differently. Its `process_user_input` method adds the new text to the stored history first and then sends the entire list:

```python
def process_user_input(self, user_input):
    self.session_state.messages.append({"role": "user", "content": user_input})

    response_message = self.generate_message(
        messages=self.session_state.messages,
        max_tokens=2048,
    )

    if "error" in response_message:
        return f"An error occurred: {response_message['error']}"
```

`generate_message` is the class's wrapper around `messages.create`, and it returns a dictionary with an `"error"` key when the call raises an exception. In that case the method stops and returns the error text as a string. With this pattern, the parent's earlier Saturday question travels along with the follow-up.